**The session shows `requires_action` and a workflow run has gone idle. How can I tell if money is what stopped the run?**

The event alone won't say. In Claude Managed Agents (beta), `workflow_run.status_idle` gives no reason, and either the budget or your interrupt could be behind it.

Normally you check the session's `stop_reason` for `budget_reached`. Yours reports `requires_action` instead, so use one of two other checks:

- Look for a `session.thread_status_idle` event from one of the session's threads whose `stop_reason` is `budget_reached`.
- Compare the session's `usage.list_cost` with its budget. The budget's amount is in cents, so `"500"` is $5.